Verifying a Claude Tag authorization server connection takes one small read and two log checks. In a channel where the connection applies, start a new thread and send:

```text
@Claude call GET /openapi.json on https://api.example.com and tell me what the API offers.
```

Next, look in your authorization server's logs for a JWT bearer grant whose token has your **Subject prefix**, the console value that your organization's token subjects start with. Finally, look in your API's logs for a request carrying the access token that the server issued. A direct message with `@Claude` can't be used for this test.